**Someone told me a compaction block can't take part in prompt caching because it's signed. True?**

That's mistaken. With Claude's on-demand compaction (beta, header `compact-2026-09-04`), the response holds one `compaction` block containing the summary text and a signature, and that block goes first in `messages` from then on. Setting `cache_control` on it is supported, and it places a cache breakpoint after the summary.

The signature does constrain other edits. If you change the block's `content` or `signature`, the request fails with a 400 (`compaction_content_mismatch` or `compaction_signature_invalid`), so leave both exactly as returned.

With prompt caching on, `input_tokens` counts only the tokens after the last breakpoint. When you estimate how large the next request will be, add `cache_read_input_tokens` and `cache_creation_input_tokens` too.